`memory_path_conflict_error` is the error that Claude Managed Agents memory stores (public beta) return, with HTTP status `409`, when `memories.create` targets a `path` that already holds a memory. A memory is one text file inside a store, addressed by its path. The error includes `conflicting_memory_id`, the ID of the memory occupying that location. In this Python SDK example, running the call a second time against the same store produces the conflict.

```python
client.beta.memory_stores.memories.create(
    store.id,
    path="/formatting_standards.md",
    content="All reports use GAAP formatting. Dates are ISO-8601...",
)
```